An English teacher is comparing job offers from schools in Seoul, Taipei, Hanoi and Chiang Mai. She builds her lesson plans with an AI assistant and does not want to sign a contract and then discover that she has moved somewhere it is not offered.

None of the four offers poses that problem for Claude, which can be accessed in South Korea, Taiwan, Vietnam and Thailand. In East and Southeast Asia, the supported locations are Brunei, Cambodia, East Timor, Indonesia, Japan, Laos, Malaysia, Mongolia, the Philippines, Singapore, South Korea, Taiwan, Thailand and Vietnam. Support is stated per location rather than for Asia overall, so an offer from anywhere else needs its own check. She can do that by looking for the place in the Claude Help Center article "Where can I access Claude?".